A travel blog platform asks Claude to write captions for pictures that are already published online. Its script downloads each picture, encodes it as text and works out the format label, and the developer suspects that most of this code is unnecessary.

For a picture with a web address, the Messages API offers the `url` source type. The image content block names the address:

```json
{
  "type": "image",
  "source": {
    "type": "url",
    "url": "https://platform.claude.com/docs/images/vision-example.jpg"
  }
}
```

Compare this with a `base64` block, whose `source` holds the encoded picture in `data` and its format in `media_type`. The `url` block above has neither field, and building it takes no download and no encoding in the platform's own code. The caption script can swap in each picture's address and place the block in a `user` message's `content` array with the caption request.